Review exemptions in Sign in with Claude (beta) cover two kinds of OAuth apps. The first is an app restricted to members of your Claude Console organization: select the organization under **Who can link** on the **Settings** tab and save, and the status reads **Active**, though nobody else can sign in. The second is an app whose organization Anthropic invoices, which is live as soon as you publish it. Opening a members-only app to others later can stop members from signing in until Anthropic approves it.